# Troubleshooting: the Add RBAC Group Member call fails

**Symptom.** A `POST` to `/v1/organizations/rbac_groups/{rbac_group_id}/members`, the beta Claude API endpoint that adds a User to an RBAC Group, returns an error instead of HTTP 200.

**Look at the error code first.** The endpoint's own error codes are delivered in the response body as the value of `error.details.error_code`. Three are defined:

| `error.details.error_code` | HTTP status |
|---|---|
| `rbac_group_grants_owner_access` | 400 |
| `rbac_group_owner_access_unconfirmed` | 400 |
| `sandbox_egress_restricted` | 403 |

A 400 status alone does not identify the failure, because `rbac_group_grants_owner_access` and `rbac_group_owner_access_unconfirmed` share it. Of the three endpoint-specific codes, only `sandbox_egress_restricted` arrives with a 403.

**If none of the three codes is present.** Every method of the Claude API can also return the general HTTP errors, and Add RBAC Group Member is no exception. A failure without one of the listed codes may be one of those general errors.

**Check the organization.** The RBAC Groups API, this endpoint included, serves Claude Enterprise organizations only. Confirm that the organization making the call is a Claude Enterprise organization.

**Check where the group came from.** If an identity provider provisioned the group, its source type is `"scim"`, and the API cannot change who belongs to it. Repeating the request will not add the User to a group of that kind.